**Q: Would raising `CMA_SANDBOX_MAX_IDLE` let one sandbox survive a 90-minute turn? We use Docker Compose for self-hosted Claude Managed Agents.**

A: It won't. `CMA_SANDBOX_MAX_IDLE` sets how long a sandbox keeps running after a turn. A separate limit stops a sandbox after about 1 hour, even in the middle of a turn, and no setting changes it. The same limit applies on Kubernetes, so moving there doesn't avoid it.

Your 90-minute turn isn't cancelled. It continues in a new sandbox. Your client receives no event for the switch, so client code can't rely on a notification to react to it. Only some work carries over: files in `/workspace` are kept, while files in `/tmp` are lost.